An agency builds a tabletop-game narrator on Claude Sonnet 5.5, then hands it to a client who uses a separate, unlinked account. Saved conversations are replayed from the client's account, reasoning included. No errors show up, and the agency wonders whether the model still sees its earlier reasoning.

It doesn't. Thinking blocks, the parts of a response that carry Claude's thinking, are tied to the model and the conversation on Claude Sonnet 5.5. They also work only in the account that produced them or in an account linked to it. When a different account sends such a block, the API drops it before the model sees it, and the request succeeds. That is why nothing fails.

To keep those blocks working, the conversations must continue from the producing account or a linked one. Blocks produced by earlier models aren't affected by the account rule.